**The reviewer's ID goes on the roster once**

A roster entry in a Claude Managed Agents (beta) multiagent session is a reference to an agent that the lead, or coordinator, may spawn, and the lead may spawn it many times. Each spawn opens a thread, a context-isolated event stream with its own conversation history. A lead that wants independent review passes on one code change therefore lists a single read-only reviewer and sends the same brief to several of its threads. In the Python SDK, with `reviewer` created earlier by `client.beta.agents.create`:

```python
"subagents": {"type": "enabled", "predefined_agents": [reviewer.id, {"type": "self"}]}
```